A consultant who sets up sales tools for small clients always asks the same thing before recommending one: if automated work is underway, is there a way to see it and a way to stop it? He is now reviewing a prospecting plugin for a client that sells office furniture.

The plugin is Unify, listed in the Claude marketplace for finding, enriching, and sequencing prospects. Its tool list includes two agent tools, `list_agent_runs` and `cancel_agent`. By their names, the first lists agent runs and the second cancels an agent, which correspond to his two questions.

He also notes two further tools in the list, `answer_question` and `get_me`. The Unify listing presents all four by name only and gives no description of their inputs or outputs, so his notes for the client record the exact names and nothing more.